An admin who wants proof that nothing is left on the earlier Claude in Slack can look in two places in the admin settings. On the **Channels** tab, the text **legacy Claude in Slack** should be absent from every row. On the **Slack** page, **New** should be the value of **Claude Tag version**, and the workspace should appear under **Connected workspaces**. Together these results confirm a finished switch to Claude Tag.